**The skill `description` line and how to test it**

The `description` line in a skill's `SKILL.md` frontmatter is what Claude uses to decide when to load that skill. An expense skill in a plugin might read:

```markdown
description: File an expense report. Use when the user mentions a receipt, reimbursement, or expense, or asks to submit spending for approval.
```

To try the skill in Claude Code with the plugin loaded, describe one of the situations this line names, such as a receipt you want reimbursed.